`skills` on a Claude Managed Agents agent is capped at 500 entries. Each entry is a reference to a skill, and the field's type is array. It sits at the top level of the agent object, next to `name`, `model` and `tools`, in the configuration that sessions later reference by ID. Supplying it is optional: an agent needs only `name` and `model`, so one that uses no skills leaves the array out.